**Is there a plugin that lets my agent actually phone me and hear what I say back?**

CallMeMCP Phone, a plugin listed in the Claude marketplace, is described as doing that. According to its listing, your agent calls or texts your phone and gets your spoken answer back as text. The listing names both iPhone and Android as supported phones. On a call, then, you reply by speaking, and what reaches the agent is the text form of that reply. The plugin depends on a hosted MCP at callmemcp.com, and it needs the /call-me app from callmemcp.com, so adding the plugin to Claude is only part of the setup.